**Mute Steward's progress comments** is a switch under **PR Steward** in **Settings > Code** on claude.ai that mutes PR Steward, Claude's agent for GitHub pull requests, on every pull request you open. A muted PR Steward keeps working but skips most comments that only report progress. If the switch is on when PR Steward starts on a pull request, it stays muted there even after you comment `@claude steward unmute`.